**Q: Penny, the travel AI assistant: built on Claude?**

Yes, the latest generation of Penny was built on Claude, according to a testimonial from the company behind it in Anthropic's article "Building commerce agents with Claude." The company described a trip as one of the most complex things a person buys, involving flights, hotels, cars and dozens of options to weigh against each other. Penny navigates all of that in one conversation and surfaces the best options and best value. The company explained its choice this way: "We built the latest generation of Penny on Claude because that kind of reasoning is exactly what Claude models are good at."